**Which interpreter is new enough for Claude API calls from Python**

Python 3.10 is the lowest version to have in place before running `pip install anthropic`. A project on 3.10 or anything newer meets the requirement, while a project still on 3.9 needs a newer interpreter first. This minimum belongs to the Anthropic SDK for Python, the library through which Python applications access the Claude API.